**Glossary: five Claude Developer Console terms introduced in 2024**

The Developer Console is Anthropic's console for developers who use the Claude API. The entries below are in alphabetical order, each with the date of its introduction.

**Output comparison mode.** A view added on July 9, 2024. It placed the outputs of different prompts side by side, so that a developer with two candidate prompts could read both results together.

**Prompt generator.** The earliest of the five, made available on May 10, 2024. With it, a developer steered Claude toward writing a high-quality prompt fitted to a specific task. Its product is a prompt, which separates it from test case generation below.

**Rate Limits tab.** A tab introduced on June 27, 2024 that showed the current API rate limits. It was announced as a place to view limits. Setting custom limits was described as a Workspaces capability.

**Test case generation.** Released on July 9, 2024, the same day as output comparison mode. The Developer Console used Claude to produce test cases for a developer's prompts automatically.

**Workspaces.** Added on September 10, 2024, with four uses:

1. setting custom spend limits or rate limits,
2. grouping API keys,
3. tracking usage by project, and
4. controlling access with user roles.

The terms fall into two families. The prompt generator, test case generation and output comparison mode concern prompts: producing them, testing them and comparing their results. The Rate Limits tab and Workspaces concern the administration of API use: the limits that apply, the keys involved and the people who have access.